Recalling the last prompt in Chat and Cowork required a modifier key after Claude Desktop v6.28899.2, released 2026-11-19 for third-party (3P) deployments: Cmd+Up did it, and on Windows and Linux the shortcut was Ctrl+Up, pressed after Insert+3 for JAWS users. Moving focus from an empty message box to the last message became the role of the plain Up arrow.